The Dealpuffin plugin, a SaaS coupon marketplace listed in the Claude marketplace, names 14 tools on its listing: `connect_coupon_provider`, `connect_proof_point`, `create_review`, `get_product`, `list_categories`, `list_my_coupons`, `list_wishes`, `publish_coupon`, `reveal_offer`, `search_offers`, `submit_feedback`, `submit_product`, `update_product` and `update_proof_config`. The listing gives these as names only, in alphabetical order.